Users of the Claude in Chrome extension stay on the classic side panel, and don't get a Claude Cowork session there, when their organization has the HIPAA configuration applied to Claude Code (local mode) and Cowork (local mode). That configuration makes Cowork in the cloud unavailable, and enabling Cowork in the cloud is the first step an Enterprise owner needs for the Cowork side panel.